**Q: We're on Claude Platform on AWS. What value goes in `external_key_id` for an AWS KMS key, and does it matter where the key lives?**

On Claude Platform on AWS, the `external_key_id` for an AWS KMS key is the key's ARN. That field identifies the customer-managed encryption key (CMEK) for the Workspace, and it requires CMEK to be enabled for your organization.

Location matters in two ways. Your organization's own key must be a single-Region key in the same Region as the Workspace. If that key is outside the Workspace's AWS account, it can be attached only by updating an active Workspace, so leave it out of the Create Workspace request (`POST /v1/organizations/workspaces`). Choose carefully, since an attached key cannot be detached or replaced.